**Which Claude model has data retention as a default requirement?**

Going through a cloud provider instead of Anthropic does not change the default data retention requirement that Anthropic published in its changelog on Dec 21, 2026. That entry covers both routes: direct use from Anthropic and use through a cloud provider. On either one, retention of data is required by default. The model subject to this rule is Claude Opus 5.6, which Messages API calls identify as `claude-opus-5-6`.